Research preview tunnels in claude.ai take up places in the same allowance as a Claude Enterprise organization's other MCP tunnels. Only archived tunnels stay out of the total. An organization with seven other unarchived tunnels and three unarchived research preview tunnels is therefore full, because the maximum is 10. At that point claude.ai shows the message "Limit of 10 tunnels reached".